Anthropic's Artemis case study lays out the problem facing traditional security stacks, which rest on static rule sets. AI-powered threats can now run from initial access to data exfiltration with minimal human intervention. Meanwhile a skilled detection engineer might write a few rules per week, and each rule calls for intimate knowledge of the log source and the attack technique, plus careful tuning to minimize false positives. The rules fall behind once new SaaS tools are adopted or configurations change.